Adspirer Search Ads, a paid search plugin on the Claude marketplace, provides a read tool and a separate write tool for each of its two ad platforms. Google Ads has `google_ads_read` and `google_ads_write`. Microsoft Advertising, also called Bing Ads, has `bing_ads_read` and `bing_ads_write`. Together these make four platform tools.